# Reading and Changing Google Project Data Controls in the Claude API: A Comparison

The Providers group in the Claude API's beta organization reference has two endpoints for a Google Cloud project's data controls. Both use the same path, which identifies the project by its project number, and the HTTP method determines whether a call reads or changes the settings.

```
GET  /v1/organizations/providers/google/projects/{project_number}/data_controls
POST /v1/organizations/providers/google/projects/{project_number}/data_controls
```

| | Read | Change |
|---|---|---|
| Endpoint name | Get Google-Managed Project Data Controls | Update Google-Managed Project Data Controls |
| Method | `GET` | `POST` |
| Path parameter | `project_number` | `project_number` |
| Purpose | Retrieves the project's encryption keys and storage buckets, with each region's status | Turns a control on or off, or changes the key or bucket set for a region |

The `GET` endpoint reports on the encryption keys and storage buckets that a Google Cloud project has for Claude on Google Cloud's Agent Platform. Its result is organized with regions in view, since it includes a status for each one.

The `POST` endpoint makes two kinds of change. It can switch a control on or off, and it can replace the key or the bucket that is set for a given region.

An update is partial. Any control that the request omits keeps its current setting, and the same holds for any region that the request omits. A caller who wants to alter one region therefore does not have to restate the settings of the other regions to preserve them.